A woman running a small ceramics shop on Shopify wants French and Japanese shoppers to read her whole storefront in their own language, and she does not want to juggle another dashboard outside the one she already uses. Reversia is designed for this case. It is a Paris-based e-commerce translation startup built on the Claude Platform, and its app is fully native to Shopify, so merchants manage everything from within their existing Shopify admin. Its scope is the entire store rather than product text alone: Reversia translates product descriptions, collections, blog posts, navigation, SEO (search engine optimization) metadata, and the structured data fields that power modern Shopify storefronts. For the ceramics seller, that means her menus and blog posts get translated along with her product pages.